**Comparison: the student page and the observation template**

For math lessons, the `k12-lesson-plan-creation` skill in Anthropic's k12-teacher-skills repository gives layouts for two documents that draw on the same `shared` content in `lesson.json`.

| | Student page | Observation template |
|---|---|---|
| Document id | `"student_materials"` | `"observation_template"` |
| Order | Warm-up with the anchor task, practice, page break, exit ticket | "How to use this", "Look-fors", "Anticipated challenges", "Exit-ticket sort" |
| Space to write | An `answer_box` with each problem | A `fill_table` with 8 blank rows |
| Exit ticket | Grouped with an `answer_box` | Pulled into "Exit-ticket sort" |

The writing spaces differ most. On the student page, which is a skeleton to adapt, a bare `answer_box` sizes to the grade band, and `ruled: true` applies when the answer is composed sentences. A sentence support appears on one problem only, the one whose hard part is the writing move. In the observation template, the table's columns are Student, Strategy seen and Next step.

That table sits beneath the look-fors, which come from the Explore phase. A plan has 3 or more of them, and each names a student response, why it matters and what to do with it. Where the anchor task has several correct responses or equations, one look-for says so explicitly, so that the teacher accepts them all.

The two documents meet at the exit ticket. Students answer it, and their responses are sorted into *Got it*, *Almost there* or *Needs re-teaching*. Each bucket has explicit criteria describing what a response in it contains, and bare labels are not enough. The criteria themselves are a `cards` block in the lesson plan, placed after the exit ticket is pulled in.